Console or Admin API? For an Enterprise Frontier Safeguards (EFS) workspace on Claude Platform, the Claude Console is the right tool when a single user profile covering the company's entire application has to be approved, as it can submit that request. The Console might also pose a question about end users, to be settled with the promptable and non-promptable offerings test. Replying **No** leads to selecting a whole-application profile or letting setup make one, and Anthropic is sent the reply.